A platform engineer reuses the key from his organization's audit tooling to build a small job that test-checks the plugin marketplace on GitHub. The key carries `read:org_audit` and `read:compliance_org_data`, and he assumes read access of that kind is enough.

It is not. Validate Plugin Marketplace Repository (`POST /v1/organizations/plugin_marketplaces/validate_repository`), part of the Plugins API for Claude Enterprise organizations, accepts an Admin API key with the `read:plugins` scope or the `write:plugins` scope. Either one of those two suffices. The `read:org_audit` and `read:compliance_org_data` scopes do not grant access to this endpoint.

He needs an Admin API key that holds `read:plugins` or `write:plugins`. Since the job only validates, `read:plugins` covers it, and he sends the key in the request as `Authorization: Bearer $ANTHROPIC_API_KEY`.